Growth, key metrics, and either market position or margins are the three subjects charted on the first page of an equity research initiation report, according to the chart list of Anthropic's initiating-coverage skill. Growth appears as a revenue/ARR (annual recurring revenue) trajectory line with historical plus projected values, and the metrics appear in a multi-panel dashboard. For the remaining slot, the choice is market positioning or margin progression. These are charts 1 to 3 in the skill's report template, which lives in the equity-research plugin of anthropics/financial-services.